**Q: We run the Claude Agent SDK in `bypassPermissions` mode for batch jobs. Is there any way to hard-block certain commands there?**

Use a deny rule. If a deny rule from `disallowed_tools` or from a settings file the SDK loads matches a tool call, Claude Code denies the call, and your `canUseTool` approval callback isn't called. The denial holds even in `bypassPermissions` mode and even when a hook returned `allow`.

In Python:

```python
disallowed_tools=["Bash(rm *)"]
```

`Bash` stays available with this entry, and calls matching `rm *` as written are denied in every permission mode. Other `Bash` calls, including `/bin/rm`, fall through to the permission mode. The TypeScript option is `disallowedTools`.